Whichever session proposes changes during an eval hillclimb on a Claude app has to stay blind to the content of test cases. That constraint reaches reporting too: a custom results page is limited in what it can show, and any detail it reveals about a test case cannot inform the following round's change. The rule is called keeping the held-out set held out, the held-out set being the test split of the eval.